**Q: We already set `CLAUDE_CODE_AUTO_MODE_SERVER` to `0` on our machines. I assume Claude Desktop picks that up and skips the provider's review?**

Don't rely on the variable. On an LLM gateway deployment, Claude Desktop's own setting, **Server-side Auto mode checks** (`inferenceGatewayAutoModeServerChecks`), takes priority over Claude Code's `CLAUDE_CODE_AUTO_MODE_SERVER` variable. To have Claude Code's built-in safety check review Auto mode's actions in place of the model provider, set `inferenceGatewayAutoModeServerChecks` to `false` even where the variable is already `0`. Users then need to quit and reopen Claude Desktop.

This is a temporary measure until the gateway meets the requirements. The built-in check ends for all organizations on February 16, 2027, and Claude Desktop 19.9903.1 or later then asks the provider for the Auto mode review even with the setting off.